**Q: Our repo has allow rules in `.claude/settings.json`. My `claude -p` script ignores them and prints a warning about the workspace. Why?**

Claude Code doesn't apply a project's `permissions.allow` rules or its `additionalDirectories` entries from `.claude/settings.json` until that folder is trusted, because both grant capability. A `claude -p` or SDK session shows no trust dialog, so in a never-trusted folder the rules stay unused and Claude Code prints a `this workspace has not been trusted` warning to stderr.

An interactive terminal session behaves differently. If you trusted only a parent folder and started in a subfolder outside a git repository, the trust dialog appears again, and the rules take effect once you accept it. The project's `deny` and `ask` rules aren't held back, since they only restrict.